The `notes` array in `waypoints/02_protocol_metadata.json`, a file created by Step 2 of the clinical-trial-protocol skill in the anthropics/healthcare repository, labels the generated protocol as a draft for planning. It also lists what remains outstanding: review by a biostatistician, IRB approval, FDA feedback and completion of items the sponsor has left as TBD. The full array reads:

```json
"notes": [
  "DRAFT for planning purposes",
  "Protocol foundation (Sections 1-6) completed",
  "Continue to Step 3 for intervention details",
  "Requires biostatistician review",
  "Requires IRB approval",
  "Requires FDA feedback",
  "Sponsor TBD items require completion"
]
```